Thousands of product descriptions need to be written from one long, shared style guide, and nobody needs them right away. On the Claude API, that job qualifies for two price reductions together. The style guide is repeated context, which is the case prompt caching addresses, and the relaxed deadline suits the Batch API. These two discounts can be combined, so the developer does not have to pick one, and the total saving against standard API calls is significant.